Priya, an office manager at an arts education charity, clicks her Claude discount link and nothing happens. When she looks at the plans, the Team choice is greyed out.

These are two separate issues in Claude for nonprofits, each with its own fix.

For the discount link, she needs to be approved first. She then applies nonprofit pricing while signed in with the email address used for verification. If that fails, she clears her browser cache and tries again in an incognito window, or she contacts Anthropic support.

For the greyed-out Team plan option, she confirms two things: that she is signed in to the correct account, and that she has admin permissions. Priya finds she was logged in under her personal address, so she switches to the work address she verified with.